Which predefined IAM role on Claude Models on Google Cloud (Anthropic managed) is the narrowest one to contain `environments.processWork`? The viewer role, `roles/claude.viewer`, stops at the read-only `get` and `list` permissions. The next role up keeps those and takes in all other permissions on workspace resources, including `environments.processWork`, `messages.create` and `messages.countTokens`. That role is `roles/claude.user`, with the display name Claude User.